In Zendesk Admin Center, the path AI > External AI is where a user enrolls in the Zendesk Bridge Open EAP. That enrollment is the condition for using the Claude marketplace plugin that triages, investigates, updates and reports on Zendesk tickets, which is named Zendesk MCP Bridge. The plugin then works in Claude with the user's existing Zendesk account and permissions.